Media plans are the subject of six tools in one Claude plugin. The names cover creating a plan (`measurement_create_media_plan`), listing plans (`measurement_list_media_plans`), getting one (`measurement_get_media_plan`), comparing plans (`measurement_compare_media_plans`), a plan's run status (`measurement_get_media_plan_run_status`) and its projected results (`measurement_get_media_plan_projected_results`). The plugin behind this set is Funnel, which the claude.com marketplace lists for cross-channel marketing analytics.